**Three of our mismatches can't progress because the organization now 404s on the Compliance API Security posture endpoint. Leave them open?**

No, close them. When an organization that once returned a 200 returns a 404 on several consecutive runs of your daily check (stored SIEM attestation activities compared with the endpoint's current results), do four things:

1. Bring in a person, one time only.
2. Resolve that organization's unresolved mismatches and its placeholders, the records that stand in for what one source lacks. This step needs no review, and it applies whatever caused the 404s.
3. Keep calling the endpoint for that organization.
4. Reopen those placeholders and mismatches if a 200 comes back.

A single 404 doesn't trigger any of this. It only means that the organization was not read on that run.